Felix moved his company's Claude Code plugin marketplace into a folder that only administrators can write to, so developers couldn't easily edit its hooks. In testing he hit two snags: Claude Code wouldn't register the marketplace, and the plugin's folder had none of the JavaScript libraries it relies on.

Both are known requirements of this setup. The company restricts marketplaces with `strictKnownMarketplaces`, and declaring the directory in managed `extraKnownMarketplaces` doesn't satisfy that restriction. Felix must add the marketplace directory to the `strictKnownMarketplaces` list as well, or Claude Code refuses to register the marketplace. That step matters only where `strictKnownMarketplaces` is in use.

The libraries are his job too. When a plugin kept in an administrator-only marketplace directory needs Node.js packages, whoever deploys it installs them in the plugin's folder inside the marketplace directory. Felix adds that installation to his deployment for each machine.